`client.beta.sessions.list` and `client.beta.sessions.update` in the Python SDK work together to reset idle time on a self-hosted Claude Managed Agents server. The first returns one agent's idle sessions, and the second sends each an update with no changes:

```python
client = Anthropic()

for session in client.beta.sessions.list(
    agent_id="agent_local_011CYm1BLqPXpQRk5khsSXrs", statuses=["idle"]
):
    print(session.id, client.beta.sessions.update(session.id).updated_at)
```

Run the loop as an administrator. If the agent is paused, wait for its status to be `paused` and run the loop just before unpausing. Each line of output shows a session ID and its `updated_at` value.